**Limiting token spend when thinking can't be turned off**

To spend fewer tokens on Claude Fable 5.2, lower the effort level, the parameter that controls how deeply the model thinks. Switching thinking off isn't an option on this model. Code carried over from Claude Opus 5 that ran without thinking needs two more checks. Its `max_tokens` value now has to hold both thinking and response text, and positional reads such as `content[0].text` must give way to selecting blocks by `type`. The configuration to delete is `thinking: {type: "disabled"}`, which produces a 400 error on `claude-fable-5-2`.